**Read, asked or skipped: how Claude for Manufacturing obtains four kinds of setup data**

The `onboarding` skill of the Claude for Manufacturing plugin decides item by item whether to read a value from a system or ask a person. The plant's ERP, when it is Oracle NetSuite or Infor M3, can answer some questions and not others.

| Item | NetSuite live | Infor M3 live | Neither connected |
|---|---|---|---|
| Vendor list | Read | Read | Approved supplier list requested as a document |
| Which vendors are approved for what | Asked | Asked | Same document |
| Scrap costing basis | Read from the connector | Asked | Asked |
| Downtime cost per hour | Asked | Asked | Asked |

Approvals are asked because an ERP holds vendors, not approvals. The skill also requests the plant's existing standard clause list and approved supplier list as documents, on the reasoning that somebody in purchasing has them.

Scrap costing basis differs between the two ERPs. "Standard cost from NetSuite" is a method, not a rate, and the live connector is the authority on which method the plant uses. Infor M3 does not give standard cost to the plugin, so with M3, or without NetSuite, the basis is asked as a plain, non-sensitive config value, and the skill records where it came from.

Downtime cost per hour is never derived. Building it from labor and burden understates it by omitting lost contribution and the cost of the missed commitment, and the plant's own figure is the one it will defend in a production meeting. A plant with no figure gets a placeholder and a row on the gaps list of missing items.

One condition removes a question altogether. For labor rate, burden rate, margin rules and downtime cost, the four `MFG_*` environment variables are checked first by name without being printed, and any that is set is not asked.